`artifactsDesignSystemsEnabled` is a configuration key for Claude Desktop on third-party (3P). When an administrator sets it to `false`, design systems are turned off while the Design and Slides features stay on. Design systems are the brand and style templates that Claude follows when it creates designs and slide decks. The key requires Claude Desktop 19.9903.0 or later.

```json
{
  "artifactsDesignSystemsEnabled": false
}
```